**Q: I was browsing the claude-cookbooks repo and found a file called `Q2_2024_Financial_Forecast.md` with cash and runway numbers for TechStart Inc. Is that a real company's financial data?**

No. TechStart Inc is a made-up example company, and its figures are sample data. The file lives at `claude_agent_sdk/chief_of_staff_agent/output_reports/Q2_2024_Financial_Forecast.md` in Anthropic's claude-cookbooks GitHub repository. It is a sample output report for the Chief of Staff agent example, one of the recipes for building agents with the Claude Agent SDK. The report is a Q2 2024 financial forecast, and numbers such as $10,000,000 cash in bank and a $500,000 monthly burn rate belong to that fictional scenario.